To find out which Slack workspaces and channels have not moved to Claude Tag, an admin scans the list at **Claude's access > Channels** in the Claude Tag admin settings. Pairing defaults everything to **New**, so the check is usually quick. Each holdout is corrected on its own **Advanced** tab by choosing **New** for **Claude Tag version**. Apart from the **Slack** row, which is never flagged, holdouts can be recognized in the **Changes from defaults** column by the words **legacy Claude in Slack**.